PlanetScale is a connector listed in the Claude marketplace at claude.com/marketplace/plugins/planetscale-connector. Its listing sums it up in one line: "Authenticated access to your Postgres and MySQL DB's". The page carries an "Add to Claude" link for adding the connector to Claude. Both database engines, Postgres and MySQL, are covered by this one connector, and the listing names 15 tools that come with it.